**Can I stop paging when a Safety Cases page comes back empty?**

*My loop quits as soon as `data` has fewer items than I asked for. That's the last page, surely?*

That check can lose results. In Anthropic's Safety Cases API (beta, part of the Compliance API), a page may be short, or contain nothing at all, while more pages remain. Lists of Safety Cases and lists of Safety Notices, which are Anthropic's messages about your cases or organization, both return two fields: `data` and `next_page`. Only `next_page` tells you whether you're finished. While it has a value, send that value as the `page` parameter to get the following page. Stop when a response has `next_page` equal to `null`, and read every page up to that point.